Lena, an operations analyst at a travel-booking startup, wants to count the cases about flagged messages that Anthropic sent her organization in one month. Her notebook downloads the whole history and discards most of it.

List Review Cases (`GET /v1/compliance/review/cases`), in beta on the Claude API, can narrow by time. Four date-time parameters filter on when a case was sent: `created_at[gt]` (after), `created_at[gte]` (at or after), `created_at[lt]` (before) and `created_at[lte]` (at or before). The matching `updated_at[gt]`, `updated_at[gte]`, `updated_at[lt]` and `updated_at[lte]` filter on when a case last changed.

```bash
curl -g "https://api.anthropic.com/v1/compliance/review/cases?created_at[gte]=2026-11-01T00:00:00Z&created_at[lt]=2026-12-01T00:00:00Z" \
    -H 'anthropic-version: 2026-10-21' \
    -H "Authorization: Bearer $ANTHROPIC_API_KEY"
```

One filter is deliberately loose: `updated_at[gte]` also returns cases slightly older than the given time, so that a sync misses no change. Lena's key is an Admin API key with the `read:compliance_review_cases` scope.